**Giving Claude a service key without pasting it each time**

Sofia builds a weather dashboard that calls a third-party forecast service. To let Claude test against it in Claude Code cloud sessions, she has been pasting the API key into the conversation at the start of every task.

In an Anthropic-hosted cloud environment, network secrets are the place for API keys and tokens for services that Claude calls. Sofia adds the key once, on the environment, and lists the hosts it belongs to. From then on the agent proxy attaches the key to requests for those hosts.

One exception applies: a key that the agent proxy can't attach stays in an environment variable. Anyone who uses the environment can read its environment variables, so Sofia considers who else uses that environment before storing such a key there.